The synthesize-research skill from Anthropic's product-management plugin aims for 5 to 8 key findings and orders them by priority, defined as frequency x impact. Every finding has five elements: a finding statement of one clear sentence, evidence with source attribution, frequency (how many participants or sources support it), impact on the user experience or business, and a confidence level. Confidence is High for strong evidence, Medium for suggestive evidence and Low for an early signal.